**Our Claude Console org is linked to a parent organization. I expected to flip a Compliance API toggle in the Console like everyone else. Where is it?**

A linked Console organization doesn't follow that route, and your path depends on Enterprise Frontier Safeguards (EFS). Accepting the EFS and Enterprise Data Controls terms turns on the Compliance API for your organization, and a linked Claude Console organization that has accepted them skips the standard setup steps. If your linked organization does not have EFS, there is nothing to turn on in Claude Console. Ask whoever manages your parent organization to enable the Compliance API, or contact your account team. In a Claude Enterprise tenant, enablement at the parent cascades to every linked organization.